A foundation program officer asks why a nonprofit lender would invest in AI for loan decisions when far bigger online lenders dominate on resources. He wants the lender's own reasoning.

Bulbul Gupta, CEO and President of Pacific Community Ventures (PCV), gave it as a set of hopes for PCV's Claude underwriting co-pilot, an early-stage tool to assist loan decisions. "What we're hoping is that this helps us speed up the decisions to get to yes, and allows our underwriting team to spend more time building trust and outreach in our communities and getting more maybe's to yes," Gupta said. Gupta added that this helps PCV deploy affordable capital into communities faster.

Gupta called it "a rare competitive advantage our field needs to compete with much larger venture backed fintechs who offer higher rates." These were stated hopes, not measured results.